**Approving every single call is wearing me out, but unattended shell access scares me. Middle ground?**

Combine two policies in one toolset. Claude Managed Agents (beta) lets you make `auto` the default, so the server evaluates each call, and override `bash` to `always_ask`, so each shell call waits for you. In Python:

```python
agent = client.beta.agents.create(
    name="Ops Agent",
    model="claude-opus-5-6",
    tools=[
        {
            "type": "agent_toolset_20260401",
            "default_config": {"permission_policy": {"type": "auto"}},
            "configs": [
                {"name": "bash", "permission_policy": {"type": "always_ask"}},
            ],
        },
    ],
)
```

The other tools can still pause now and then, because `auto` asks you when the server reaches no determination. Calls that it allows run with no human review, so add a `configs` entry for any other tool you need to see first.